**Will any MCP client handle machine-to-machine authentication?**

Not every Model Context Protocol (MCP) client can be counted on to authenticate without a user present. A team planning a CI/CD pipeline or background service that reaches an MCP server using a client ID and secret, or a signed JWT assertion, needs to verify that its particular client implements that flow, because availability varies by client. The feature to check for is the OAuth Client Credentials extension, whose identifier is `io.modelcontextprotocol/oauth-client-credentials`.